**Q: I'm new to the Type plugin for Claude and noticed lots of tools starting with type_apps_. Is there anything besides app tools, say for channels or automations?**

There is. Alongside the `type_apps_*` tools, Type's Claude marketplace listing shows eight others:

```
type_auth_status
type_automations_history
type_automations_status
type_automations_test
type_channels_archive
type_channels_create
type_channels_list
type_channels_merge
```

By prefix they fall into three groups. `type_auth_status` stands alone. Three are automation tools, ending in `history`, `status` and `test`. The remaining four are channel tools, ending in `archive`, `create`, `list` and `merge`. Channels, together with Spaces, are where the listing says work stays organized in Type's shared workspace so that a team can find it and build on it.